At an engineering consultancy, an IT administrator is puzzled. The whole structural team works in a Claude project, yet her export of that project's access list shows no row for most of its members.

One thing to check is whether the team was granted access together. The Claude Compliance API's List project collaborators endpoint, `GET /v1/compliance/apps/projects/{project_id}/collaborators`, returns one entry per active role assignment, and an assignment can go to a group. An entry with `type: "group"` is an RBAC (role-based access control) group that was granted a role on the project. The group is identified by `group_id`, a string holding a tagged ID, alongside `granted_at` and a `role` of `"admin"`, `"editor"`, `"owner"` or `"viewer"`.

If her export keeps only entries with `type: "user"`, it drops these rows. She should include group entries and record each `group_id` with its `role`.